**`thinking.display` and text before a tool call**

`thinking.display` is the Claude API setting that affects what a `thinking` block shows. It matters for tool use because, on some Claude models, text that Claude writes before a tool call can come back as a `thinking` block rather than a `text` block. That includes text written before a call to `wait`, the async tools tool that Claude calls when it has nothing else to do or say until a slow result arrives. On those models, the default `thinking.display` leaves the block empty, so the application gets none of the words.